**Attaching an annotated service account to the server**

A Kubernetes service account that carries your cloud's workload identity annotation is how a self-hosted Claude Managed Agents server in a cluster obtains a cloud credential. The chart's `values.yaml` tells you which annotation to use. Once the account exists, the server chart learns its name through `server.serviceAccountName`. One platform asks for a second value: a cluster on Azure Kubernetes Service must also have `server.azureWorkloadIdentity` turned to `true`.